Couples using a wedding planning app often start the slow seating-chart generator and then think of something else, such as wording for the invitations. The developer has been parking these follow-ups in a local list until the chart is done.

With async tools in Claude Managed Agents (beta, header `managed-agents-2026-04-01`), the list is unnecessary, because a client can send a user message while a custom tool call is still running. A message is a `user.message` event sent to the session. In Python, where `client = Anthropic()` and `session_id` holds the `sesn_` ID:

```python
def send_message(text: str) -> None:
    client.beta.sessions.events.send(
        session_id,
        events=[{"type": "user.message", "content": [{"type": "text", "text": text}]}],
    )

send_message("While that runs, draft the invitation text.")
```

The same function sends the opening request and the follow-up. Async tools are turned on when the session is created.